A dated title followed by one block per channel is the layout Claude is told to use when it reports recent activity across several Slack channels. The report opens with `*Channel Digest — <today's date>*`. Below that, every channel appears under a heading such as `*#channel-1*` or `*#channel-2*`, with its summary points listed as bullets beneath the heading. This output format is specified by the `channel-digest` command of the partner-built Slack plugin, found in the GitHub repository anthropics/knowledge-work-plugins.